An airline chatbot answers baggage questions, then tries to swap in rebooking instructions and tools when a passenger mentions a cancelled flight. The turn never goes through.

The bot runs on message threads, a beta feature where the server stores the conversation along with the `system` and `tools` from the first request. After a thread has its first response, the SDK helper refuses a turn that changes `system` or `tools`. The API also rejects a change to any fixed field, with a `thread_fingerprint_mismatch` error that names the fields.

Two routes work. One is starting a new thread from `thread.params` with the new values. The other is calling `thread.fork()` and applying `thread.update(...)` to the fork before its first turn. For a `system` or `tools` change on a model with preserved thinking, skip the fork: use the params and leave out the thinking blocks.